Picture a session in Claude Managed Agents (beta) where the agent requests a custom tool that adds a note to a support ticket, and the session is interrupted before the application executes it. If the interrupt closed that request, the note should not be written. The general rule is that an application running custom tools skips every call that closed before it ran the tool. Interrupts are an example of what leaves behind such a closed call.